**Keeping the Bash prompt for sandboxed commands in Claude Code**

An organization that wants Claude Code to ask before Bash commands can put `Bash` or `Bash(*)` in `permissions.ask` on the Enterprise Admin Console's **Claude Code** page. A rule like this, without a pattern, has a gap: a developer can silence it for commands that run in the sandbox by setting one sandbox key to `true`. The administrator closes the gap by giving that key the value `false` in the console JSON. The key is `sandbox.autoAllowBashIfSandboxed`.

```json
{
  "permissions": { "ask": ["Bash(*)"] },
  "sandbox": { "autoAllowBashIfSandboxed": false }
}
```